"Adjust limit" is the control in Claude's Settings > Usage page for setting a monthly spend limit on usage credits, the pay-as-you-go credits that cover use beyond a Pro, Max, or Ultra plan's included limits. The limit is the maximum amount the subscriber is willing to spend on usage credits each month. Selecting "Set to unlimited" removes spending restrictions instead.